A teaching assistant in a chemistry department is automating lab announcements to a Zoom chat channel. She knows where to send the request and now asks what the smallest body is that she has to include.

Two fields are enough in the minimal JSON payload given by the team-chat skill of the Zoom plugin, a partner-built Claude plugin in the GitHub repository anthropics/knowledge-work-plugins. For a Zoom Team Chat API message to a channel, the skill shows:

```json
{
  "message": "Hello from my integration",
  "to_channel": "CHANNEL_ID"
}
```

The `message` field carries the text to send, and `to_channel` carries the channel ID, which replaces the placeholder `CHANNEL_ID`. The payload goes to `POST https://api.zoom.us/v2/chat/users/me/messages`.

One condition applies, and the skill lists it among its common pitfalls: `to_channel` must be a channel that the authenticated user can access. The assistant therefore confirms that her account can access the lab's channel.